The inventory in the Claude Enterprise Plugins API is the list of the organization's plugins returned by `GET /v1/organizations/plugins`. It is not a mirror of pipeline uploads. Members and administrators are able to add plugins in claude.ai, so entries may appear that no pipeline created. Plugins published by Anthropic are not inventoried at all; the Analytics APIs report their usage.